**Code review: a startup warm-up function**

A pull request for a chat service on the Claude API contains this Python SDK helper. It is meant to write the system prompt to the prompt cache at boot. Production requests use `claude-opus-5-6` with adaptive thinking and high effort.

```python
def warm_cache():
    client.messages.create(
        model="claude-opus-5-6",
        max_tokens=1,
        system=[{
            "type": "text",
            "text": SYSTEM_PROMPT,
            "cache_control": {"type": "ephemeral"},
        }],
        messages=[{"role": "user", "content": "warmup"}],
    )
```

**Comment 1: change `max_tokens=1` to `max_tokens=0`.** Asking for one token is the older workaround. With zero, the response holds nothing to discard, output tokens are not billed, and a later reader can see that the call exists only to warm the cache.

**Comment 2: the thinking and effort arguments are missing.** Both settings become part of the rendered prompt that the cache matches on. Since this helper omits what production sends, it may create an entry that live requests never read. Add `thinking={"type": "adaptive"}` and `output_config={"effort": "high"}`.

**Comment 3: be selective when copying production arguments.** The author suggested reusing the production request wholesale. That fails if the request sets `stream: true`, because streaming a `max_tokens: 0` call produces an `invalid_request_error`.

**Comment 4: watch `output_config` and `tool_choice`.** The `effort` value inside `output_config` belongs in the pre-warm, while `output_config.format` does not, as it triggers the same error. A `tool_choice` of `{"type":"tool"}` or `{"type":"any"}` is rejected with `max_tokens: 0` too, so either value has to stay out of the helper.